**Q: A colleague told me the S&P Global earnings preview is mostly bullets and numbers, not essay-style writing. True?**

A: Your colleague has it right. The Length Rule of the `earnings-preview-single` skill, found in the partner-built S&P Global plugin of Anthropic's `anthropics/financial-services` repository, sets a target of 4-5 pages when printed. The report is meant to be dense with figures and data, with a tight narrative that gets straight to the point. Long multi-paragraph narratives are explicitly disallowed in favor of tight, punchy bullet points. In the skill's own words, "Every sentence must earn its place. If you can say it in fewer words, do so."